**Q: New to this. Is there a way to tell a dream what I care about when it reorganizes my memory store?**

There is: the `instructions` parameter of `POST /v1/dreams`. A dream is the Claude API's asynchronous job that reads a memory store and past session transcripts and writes a reorganized store (beta, header `anthropic-beta: dreaming-2026-04-21`). `instructions` is optional text that steers two things: how the dream reads the sessions and how it organizes the output memory store. If you supply a string, it must be 1 to 4,096 characters long, so an empty string is too short. For example:

```json
"instructions": "Group memories by project and focus on recurring user preferences."
```

The dream object echoes your text in `instructions`, or shows `null` if you gave none.